**Q: I assumed an MCP app widget could load from any external origin unless I locked it down. Is that the default?**

No, the default is the opposite. Anthropic's `build-mcp-app` skill says the default is block-all, so external origins have to be declared. You do that with `csp.{connectDomains, resourceDomains, baseUriDomains}` under `_meta.ui`, and the key belongs on the UI resource that serves the widget, not on the tool. The skill warns that `frameDomains` is currently restricted in Claude.

One more `_meta.ui.*` key also goes on the resource: `prefersBorder: false`, which drops the outer card border that the host draws around the widget on mobile.